**Why does Claude Code reject `Bash(ls) x` in my `permissions.allow` list?**

The rule has text after its closing parenthesis. A Claude Code permission rule names a tool and what it may do, in the form `Tool` or `Tool(content)`, and it must end at the closing `)`. In `Bash(ls) x`, the trailing ` x` makes it malformed, so Claude Code skips that rule and keeps the rest of the file in effect.

Parentheses inside the content are allowed and are treated as literal characters. Well-formed rules look like this:

```json
{
  "permissions": {
    "allow": [
      "Bash(npm run lint)",
      "Bash(npm run test *)"
    ]
  }
}
```

Run `claude doctor` to list the entries that were rejected.